# Practice problems: investigating with Compliance API data

These problems cover two skills with the Claude Compliance API: linking Activity Feed records to a SIEM (security information and event management system), and knowing what can still be fetched.

**1. A parser crashes reading `actor.ip_address` on a `scim_directory_sync_actor` activity. Why?**
That actor type, like `anthropic_actor`, has neither an IP address nor a user agent. Inspect `actor.type` before reading either field.

**2. You want to learn which network and which client app an action came from. Which fields help?**
Join `actor.ip_address` to network, VPN and endpoint logs. Join `actor.user_agent` to endpoint and device inventory; it also points to the client app that made the request. `created_at` lines the activity up in time with any other source.

**3. A user changed their display name and email. Which key still groups their activities?**
`actor.user_id`, an opaque identifier that stays the same through such changes and across all Compliance API endpoints and payloads. Map it to the identity provider's stable user identifier, and use `actor.email_address` with directory email when a stable ID is unavailable. Both appear on `user_actor` activities.

**4. An organization with HIPAA readiness enabled requests a local session transcript that is 45 days old. Should it expect a result?**
No. Transcripts of sessions on users' machines last 30 days in such organizations. Elsewhere they last 6 years by default, or for the organization's custom conversation retention period when a finite one is set.

**5. Name the six categories with their own retention horizon.**
Activity Feed records; chat, file and project content; local session transcripts; remote (cloud) session transcripts other than Claude Tag; Claude Tag session transcripts; and content hard-deleted through the API, which isn't retained at all.